**Q: Schemas exported from our REST spec get a 400 on Claude Opus 5.6. The optional `middle_name` field has `"nullable": true`. Isn't that standard?**

It's standard OpenAPI, not JSON Schema. In a structured outputs schema (JSON outputs or strict tool use), Claude Opus 5.6 and Claude Sonnet 5.6 return a 400 for `nullable`. Put null in the type list instead:

```json
"middle_name": {"type": ["string", "null"]}
```

A field that uses `enum`, `const` or `allOf` takes a different form, `anyOf` with a `{"type": "null"}` branch:

```json
"plan": {
  "anyOf": [
    {"type": "string", "enum": ["basic", "pro"]},
    {"type": "null"}
  ]
}
```

Search the whole exported spec for `nullable`, since any remaining occurrence is still a keyword outside JSON Schema.